Max output for Claude Sonnet 5.5 depends on which API handles the request. The synchronous Messages API caps a response at 128K tokens. The Message Batches API can go as high as 300K output tokens, but that higher ceiling is a beta feature and applies only when the request includes the `output-300k-2026-03-24` beta header.